**Decision guide: supporting longer sessions on self-hosted Claude Managed Agents**

A self-hosted Claude Managed Agents server ends a session when a turn reads a thread whose events exceed the event read limit. By default that limit is computed from container memory, so the way to raise it depends on how the server is deployed.

**Should you simply raise `limits.max_event_read_bytes`?** No. With the setting raised and memory unchanged, the server can run out of memory. Raise the memory limit and let the read limit follow.

| Container memory limit | Event read limit |
| --- | --- |
| None (Docker Compose default) | 512 MiB |
| 6 GiB | 1 GiB |
| 10 GiB | 2 GiB |

**Running on Kubernetes?** The server Helm chart sets `server.resources.limits.memory` to 6 GiB out of the box. Choose a higher value, adjust `server.goMemLimit` upward if your values define it, and apply the change to the release.

**Running on Docker Compose?** Add a memory limit of 6 GiB or more to the `cma-server` service in `docker-compose.yml`. The container must then be recreated with `docker compose up -d --force-recreate cma-server`, and `docker compose ps cma-server` should show `healthy` afterward.

**When is it safe to recreate the Compose container?** Once sessions have gone idle and their sandboxes have stopped, since acting sooner risks interrupted sessions and lost unsaved memories. The shell matters too. It must have no `ANTHROPIC_`, `CMA_`, `SSL_CERT_` or proxy variables, and the command needs the same `-f` options or `COMPOSE_FILE` value that brought the stack up.